A hotel chain's IT team keeps a spreadsheet of which Claude setup is switched on in which Slack channel. It drifts out of date whenever someone forgets to edit a row, and the developer wants to know what the platform's own record of such a link looks like.

The Claude Tag API, in beta for Claude Enterprise organizations only, models the link as a Bundle target. A Bundle holds a name, a description and instructions, and a Bundle target records one Bundle attached to one Slack channel or one Slack workspace. The object is `beta_claude_tag_bundle_target`, found on `beta/organization/claude_tag/bundles/targets`.

Each spreadsheet row therefore corresponds to one Bundle target. A Bundle attached to the front-desk channel and to the housekeeping channel has two targets, one for each attachment, and a Bundle attached to a workspace has a target for that workspace.